The OAuth authorization code flow with PKCE is what Claude Platform OAuth (beta) uses to link a customer for Linked billing, the feature that lets a customer's Claude organization pay for a product's Claude usage. In this flow a user approves the app on `auth.claude.com`, the browser returns with a one-time code, and the product's back end exchanges that code for a connection ID and OAuth tokens.